A designer hands Marcus a picture of a new checkout page for a bakery's online shop. Marcus has Claude Code write the layout, but he is the only one looking at the rendered page and comparing it with the picture.

For UI work, Anthropic's AI-native SDLC playbook (August 2026) calls a way for Claude to see the result crucial. That means either a browser tool or a screenshot utility wired in via MCP. Marcus supplies one of those along with the mock, the design image to match, and lets Claude iterate through four steps: implement, screenshot, compare and adjust.

According to the playbook, two or three rounds is normal, and the result should improve with each one. A stated target such as "the screenshot matches the attached mock" lets Claude check the work without asking him.